`resultType` is a string on `CallToolResult`, the result of a `tools/call` tool invocation in the Model Context Protocol (MCP). It indicates the type of the result so that the client can determine how to parse the object. Servers implementing protocol version 2026-07-28 MUST include it, as in `"resultType": "complete"`. Servers on earlier protocol versions do not send it, and for backward compatibility a client receiving such a result MUST treat the missing field as `"complete"`.